For help writing, formatting, tagging, planning and reviewing material for Tumblr, the Claude marketplace on claude.com lists a plugin made up of 14 Agent Skills, which its listing calls practical. According to that listing, the skills work on Tumblr posts, media, reblogs, community discussions and editorial calendars that are ready for the queue. The plugin is named "Tumblr Posts Skills - Automations.app", and its page offers an "Add to Claude" option.